Displaying each piece of Claude's answer directly above its supporting quotes takes two nested loops in the Claude API C# SDK. The outer loop is `foreach (var block in response.Content)`, which begins with `if (!block.TryPickText(out var text)) continue;` so that non-text blocks are passed over, and then prints `text.Text`. The inner loop visits the citations. An uncited block has a null rather than an empty list in `TextBlock.Citations`, so the inner loop must iterate `text.Citations ?? []`.

```csharp
foreach (var citation in text.Citations ?? [])
{
    if (citation.Value is CitationPageLocation p)
        Console.WriteLine($"  {p.CitedText}");
}
```